Setting `errors="replace"` on the write step protects a file that Claude edits through `str_replace`, the replacement command of the Claude API's text editor tool (`str_replace_based_edit_tool`). With it, Python puts `?` wherever the new content contains invalid Unicode. The reason is serious: an error at this point would leave the file empty.

```python
new_content = content.replace(old_text, new_text)
# Write ? for invalid Unicode, since an error here would leave the file empty
with open(file_path, "w", encoding="utf-8", errors="replace") as f:
    f.write(new_content)
```